**Worked example: the same request in C# and Go**

This example sends one question to `claude-opus-5-6` through the tool runner, the beta SDK helper for the Claude API that executes Claude's tool calls and returns the results. Both programs skip the intermediate messages and read only the last one. Each assumes an existing client and two tools defined earlier, one for weather and one for addition.

The C# SDK's `ToolRunner` method takes two arguments: a `MessageCreateParams` first, and the tool list separately after it. Awaiting `RunUntilDoneAsync()` gives the final message.

```csharp
var runner = client.Beta.Messages.ToolRunner(
    new MessageCreateParams
    {
        Model = Model.ClaudeOpus5_6,
        MaxTokens = 1024,
        Messages =
        [
            new BetaUserMessageParam { Content = "What's 15 + 27?" },
        ],
    },
    [getWeatherTool, calculateSumTool]
);

var finalMessage = await runner.RunUntilDoneAsync();
```

Go reverses the order. `NewToolRunner` receives the `[]anthropic.BetaTool` slice first, followed by `anthropic.BetaToolRunnerParams`, which wraps the request in its `BetaMessageNewParams` field. `RunToCompletion(ctx)` returns the final message and an error.

```go
runner := client.Beta.Messages.NewToolRunner(
	[]anthropic.BetaTool{getWeather, calculateSum},
	anthropic.BetaToolRunnerParams{
		BetaMessageNewParams: anthropic.BetaMessageNewParams{
			Model:     anthropic.ModelClaudeOpus5_6,
			MaxTokens: 1024,
			Messages: []anthropic.BetaMessageParam{
				anthropic.NewBetaUserMessage(anthropic.NewBetaTextBlock("What's 15 + 27?")),
			},
		},
	},
)

finalMessage, err := runner.RunToCompletion(ctx)
if err != nil {
	log.Fatal(err)
}
```

Neither program limits the number of iterations. To add that optional cap, use `maxIterations` in C# and `MaxIterations` in Go.